Regulars at a bicycle repair shop chat with its assistant about their bikes, and each new chat starts from zero: frame size, last tune-up and tire preference are all gone. The developer has been copying details into a spreadsheet by hand.

The Claude API memory tool covers this need. It gives Claude a directory of memory files that persist between sessions, and Claude can create, read, update and delete them. A tune-up noted in spring can be read back in autumn. The tool works on all Claude 4 and later models and is enabled with one entry, shown here in the Python SDK:

```python
client = anthropic.Anthropic()

message = client.messages.create(
    model="claude-opus-5-6",
    max_tokens=2048,
    messages=[{"role": "user", "content": "My gears are slipping again."}],
    tools=[{"type": "memory_20250818", "name": "memory"}],
)
```

Claude only requests the file operations. The shop's application runs them against its own storage.